At a five-person design studio, the founder always means to check in with new people and then gets buried in client work. A junior designer starts next week, and he wants a rhythm that will actually happen.

The hiring-screener skill in Anthropic's Small Business plugin sets three checkpoints for a hire's first 30 days, all placed on the calendar before day one.

The first is at the end of week 1 and asks whether the hire has what they need and what is unclear, since problems are cheap to fix at that stage. The second is day 14, which covers how the work is going from both sides and brings the first real feedback in both directions. The third is day 30, an honest read on fit against the rubric, the set of criteria that got the person hired.